**A Claude plugin I'm considering includes a "mod." Is that another name for a skill?**

No, the two are different things. A skill in a Claude plugin is a set of instructions that Claude follows. A mod is code, and it runs inside Claude Code. It's able to change both what Claude Code does and what Claude Code shows you.

Mods belong to the group of plugin components that run code, together with agents, hooks, and local connectors. If the plugin comes from a marketplace URL you added or a file you uploaded yourself, Anthropic's directory checks haven't covered it, so add it only if you trust where it came from.